**Q: I'm writing an MCP client. Which enum varieties does `EnumSchema` cover after the elicitation enum proposal?**

SEP-1330, created 2025-08-11 and now Final, rolls three groups into one type: single-select, multi-select and legacy. The multi-select group is itself a union of the untitled form (plain values) and the titled form (values with display names). The TypeScript definitions are:

```typescript
export type MultiSelectEnumSchema =
  UntitledMultiSelectEnumSchema | TitledMultiSelectEnumSchema;

export type EnumSchema =
  SingleSelectEnumSchema | MultiSelectEnumSchema | LegacyEnumSchema;
```

`SingleSelectEnumSchema` likewise combines untitled and titled forms, and `LegacyEnumSchema` is the older shape with the non-standard `enumNames` property. The proposal is a historical record, and the current MCP specification takes precedence over it.